`roles` is the scope that a deployment's operator adds in the operator's scope test when Keycloak, an open-source identity and access management server, is the authorization server for a self-hosted Claude Managed Agents deployment. The test passes only if that scope gets `invalid_scope`. It belongs to the tests for accepting workload authorization grants, which the deployment signs. All of those tests, including the operator's, must be run before the Keycloak realm is put to use.